The `commit` and `pr` lines of Claude Code's `attribution` setting rank below your own instructions about attribution. Claude Code tells Claude that such instructions, for example a rule in CLAUDE.md or in memory, take precedence over the commit and pull request lines. There is one exception: a line set in managed settings, which your organization deploys, is not subject to this precedence.